**Q: How does the Claude Cookbook RAG guide decide whether a final answer is right? Is it string matching?**

No, a model does the grading. In the Claude Cookbook guide "Retrieval augmented generation" (published July 2, 2024), end-to-end evaluation gives a judge model the Generated Answer from the RAG pipeline and a reference Correct Answer, and the judge compares them. The recorded run used Claude 3 Haiku for generation and Claude 3.5 Sonnet as the judge. The verdict comes back as XML: a `<content>` element holding an `<explanation>` and an `<is_correct>` value of `true` or `false`.

```xml
<content>
<explanation>The Generated Answer is correct. ...</explanation>
<is_correct>true</is_correct>
</content>
```

Expect different absolute scores if you re-run the evaluation on current models.